**Why older Java MCP servers refuse Claude Code's handshake**

During its handshake with a Model Context Protocol (MCP) server, Claude Code declares two elicitation modes, `form` and `url`. Servers on Java MCP SDK versions from 0.11.0 up to 0.17.0 are unable to parse that declaration and refuse to connect. Sometimes the failure carries the server's own wording, for example `Unrecognized field "form"`, and the same remedies work: upgrade the SDK or set `"bareElicitationCapability": true` (Claude Code v2.1.281 or later). Claude Code's own message begins `This server (Java MCP SDK 0.17.0 or older) rejected Claude Code's elicitation capability`.